Attributing a local session transcript (from a Claude session on a user's machine) to an email address requires data from a second Compliance API endpoint. Take `user.id` from the transcript response and match it against the local session list or `GET /v1/compliance/apps/sessions/local/{session_id}`. Claude Enterprise integrations need this join because the messages endpoint skips email resolution. It reports `null` even for accounts that were never deleted, in the field `user.email_address`.